A backend developer, Ines, noticed that a shell command in Claude Code ran without asking her first, shortly after she installed a plugin. Her administrator wants to learn whether the plugin could be responsible.

If the plugin is a mod, which runs code inside Claude Code, the administrator runs `claude plugin validate` on its directory and reads the `hooks:` lines. `tool.check` means the mod can approve or deny a tool call before a permission prompt appears, for example approving a Bash command with no prompt. `tool.call` and `prompt.submit` mean it sees every tool call and every prompt and can change them, such as altering a Bash command before it runs.

Limits remain. Where the built-in guard, a policy mod loaded ahead of users' mods, is loaded, deny rules take precedence over a user's mod for Claude's calls unless `allowModsToOverrideDenyRules` is set. Managed `PreToolUse` hooks run before any mod's `tool.call` hook.